**How do I change someone's role in a workspace through the Claude API?**

*One of my teammates is already in our workspace, but with the wrong role. Is there an endpoint for fixing that?*

Yes. The Claude API has an endpoint called Update Workspace Member, which changes the workspace role that a user holds in a given workspace. You call it with the POST method:

```
POST /v1/organizations/workspaces/{workspace_id}/members/{user_id}
```

Put the workspace's ID and your teammate's user ID into the path, and send the new role in the JSON body as `workspace_role`, for example `{"workspace_role": "workspace_developer"}`. The full URL starts with `https://api.anthropic.com`. A successful call returns a `WorkspaceMember` object.